# Case study: a sales team adapts and publishes a Claude plugin

A sales manager started from Anthropic's pre-built Sales plugin for Claude, which bundles skills and connectors for sales work, and opened a customize session so that Claude could rewrite it for his team.

Claude began by looking through his connected tools, which included Slack, email, and Drive, for signs of the systems in use. It then asked him to confirm its findings and fill in what it could not determine. Another manager would have seen different questions, because they depend on the plugin and on what the workspace contains.

He named HubSpot as the CRM (Salesforce is another example of a CRM for this plugin) and identified the team's call-recording tool. He described the qualification framework, the deal stages, and the competitive positioning, and he pointed to proposals and outreach that had landed well. Claude rewrote the skills to reference those tools, added the matching connectors, and packaged the plugin for him to save.

Two skills showed the effect. Briefs from `/call-prep` now applied the team's framework and drew on recent call context, and `/forecast` weighted the pipeline by the team's stage probabilities.

Since he planned further revisions, he shared the plugin through GitHub. He pushed the plugin folder to a repository that was set up as a marketplace. Each teammate added that marketplace in Claude and then added the plugin from it. Whenever he pushed a change afterwards, teammates could check for updates.